`POST /v1/messages/batches` is the endpoint of the Message Batches API on Claude Platform. It accepts a group of Messages API requests and processes them asynchronously: the caller submits the batch and collects the responses later. Those requests are billed at 50% of standard prices. A team that summarizes an archive of product reviews overnight is a good match, since nobody is waiting on each individual response and the job costs half as much.